**Does the Controller and Processor explanation apply to my plan?**

Whether Anthropic's account of data roles applies depends on the kind of product in use. That account, in which a Team or Enterprise customer is the Controller of its Users' data and Anthropic is the Processor, was written for commercial products such as Claude for Work and the Anthropic API. A person on Claude Free, Pro or Max, including one who uses Claude Code through such an account, is covered by separate privacy information, because those plans are consumer products.